A developer at an architecture firm has written a small server that searches past project drawings. It speaks the Model Context Protocol (MCP) and lives on the office network. He wants designers to use it in claude.ai, and he needs to know which plan to budget for before promising anything.

The feature he needs is an MCP tunnel, which lets an organization add a private MCP server as a custom connector. MCP tunnels in claude.ai are available only on the Claude Enterprise plan, so no other plan covers this. The firm must also ask its Anthropic account team for access, and some compliance configurations rule tunnels out.

If he instead wanted to call the drawing server from the Messages API or Claude Managed Agents, he would set up a separate MCP tunnel on Claude Platform.